A neutral professional tone is the fallback for marketing drafts when the user has no brand voice configured and offers no guidelines after Claude asks for them. Where the user's local settings file does contain a brand voice, Claude is told to use it automatically and to let the user know it is doing so. In both cases the tone has to stay consistent from the start of the draft to the end. These rules come from the draft-content skill in Anthropic's marketing plugin, in the GitHub repository anthropics/knowledge-work-plugins.